Claude Platform names roles at two levels, the organization and the workspace. The names tell them apart: Claude Console organization roles such as `developer` and `billing` are bare words, while roles for workspaces share a common prefix. The workspace level has exactly four, covering user, developer, admin and billing, and they are written `workspace_user`, `workspace_developer`, `workspace_admin` and `workspace_billing`.